**`user.custom_tool_result` in Managed Agents**

`user.custom_tool_result` is the event that an application sends to reply to a custom tool call in Claude's Managed Agents. A custom tool is one that the developer declares on the agent with `type` `"custom"`. The reply follows an incoming `agent.custom_tool_use` event, which is how the agent's call reaches the application. The result event is the answer to an allowed call. The Messages API uses a different mechanism for the same job, namely `tool_result` blocks in the next request.